**`e.input` in a `tool.check` hook**

`e.input` holds the arguments of the tool call that a Claude Code mod's `tool.check` hook is deciding on. Here `e` is the event object passed to the hook, and `tool.check` is the event where Claude Code decides whether the call may run. For the Bash tool, the shell command is in `e.input.command`, as this JavaScript line shows:

```javascript
const isPush = e.input.command?.includes('git push')
```